**A security tool held to its own standard**

A tool that hunts for vulnerabilities in other people's code can have vulnerabilities of its own. One Claude Code plugin addresses this by committing to be judged by the same standard that it applies to the code it examines, because it is a security tool, and by asking people to report any vulnerability that they find in it. That commitment appears in the security policy of the Claude Security plugin, found under `plugins/claude-security` in the GitHub repository anthropics/claude-plugins-official.